An iTerm2 user who sees dimmed `alt` text instead of the picture from a Claude Code mod, even with iTerm2 3.5 or later and Claude Code v2.1.305 or later, should check two settings. In iTerm2 the mod's `Image` element draws only under fullscreen rendering, and never while `CLAUDE_CODE_ALT_SCREEN_FULL_REPAINT` is set to `1`. The fix is to leave that variable unset and to enter `/tui fullscreen` at the Claude Code prompt.